A developer building a construction estimating tool runs self-hosted Claude Managed Agents on Amazon EKS. She has already applied her own definition for running sandboxes as ordinary containers on reserved nodes, and she now needs the Helm chart to use that definition instead of making its own.

Her definition is a Kubernetes RuntimeClass named `runc`, the object that selects the runtime and the nodes for sandbox pods. The sandbox chart learns about it from the sandbox values file. She adds these values to `cma-values.yaml`:

```yaml
runtimeClass:
  name: runc
  create: false
```

The `name` value points the chart at the `runc` class. On Amazon EKS, `create: false` stops the chart from creating a RuntimeClass of its own. The next step is to install or upgrade the sandbox chart with that values file, using `-f cma-values.yaml`.